Whether a developer writes a tool's JSON schema by hand depends on the SDK language when using the Claude API's tool runner (beta), which runs requested tools automatically. In Java the answer is no, since the SDK derives the schema from an input class annotated with `@JsonClassDescription` and `@JsonPropertyDescription`. Ruby also spares the work by converting an `Anthropic::BaseModel` subclass. A PHP developer spells the schema out as an array, and that array goes in the `definition` argument of `BetaRunnableTool`:

```php
$lookupCity = new BetaRunnableTool(
    definition: [
        'name' => 'lookup_city',
        'description' => 'Look up a city by name.',
        'input_schema' => [
            'type' => 'object',
            'properties' => ['city' => ['type' => 'string']],
            'required' => ['city'],
        ],
    ],
    run: fn (array $input): string => $input['city'],
);
```